The `<message id=...>` tag is the XML-like wrapper used in batch content moderation prompts for the Claude API, where several user messages are assessed in one request. Each message gets its own tag, and the ID is the message's index in the list. In Python:

```python
messages_str = "\n".join(
    [f"<message id={idx}>{msg}</message>" for idx, msg in enumerate(messages)]
)
```

The joined string is then placed inside `<messages>` tags in the prompt. A separate `<categories>` block holds the unsafe content categories, one per line.